**I saw the S&P - Deterministic Retrieval plugin on claude.com, so I assumed Anthropic wrote it. Is that right?**

No. The builder named on the plugin's Claude marketplace listing is Kensho, which the listing describes as "S&P Global's AI innovation engine". The page sits on claude.com because the Claude marketplace is where the plugin is listed and where it can be added to Claude. What Kensho built is a structured, API-driven way for LLMs and agent-based systems to reach S&P Global data through a set of 22 listed tools, such as `get_info_from_identifiers` and `get_prices_from_identifiers`.